The call-types guide in the Common Room plugin's call-prep skill tells Claude to infer the call type from context when the user doesn't specify one. It gives five mappings. A trial plus early signals means Discovery/Demo. An active CRM opportunity means Demo/Evaluation/Negotiation. An existing customer with a renewal date means Renewal/QBR, where QBR stands for Quarterly Business Review. Expansion signals mean an Expansion conversation. Support tickets together with declining usage mean a Save call.